**Q: Claude keeps chiming in on one long Slack thread. How do I stop that without changing the whole channel?**

Tell Claude Tag inside that thread to answer only when it's mentioned:

```text
@Claude only respond when I @-mention you
```

Once Claude has joined a thread, every reply there normally reaches it without another mention, which is why a busy thread gets noisy. After this instruction, Claude stops following that thread, and the rest of the channel is unaffected. Send the message in the thread itself. To silence the thread entirely, use the `!mute` command instead, which goes further.